Executable bits and symlinks cannot be expressed when the files of an Agent Skill are served one by one as Model Context Protocol (MCP) resources, and each file costs its own `resources/read` call. An early draft of the Skills Extension addressed both points by packing the skill directory so that one read returned everything, UNIX metadata included. That mechanism, archive distribution, was removed from SEP-2640 (created 2026-04-23) and is not part of the extension.